A litigator mentioned his employer and a pending case earlier in a chat, then started configuring his litigation assistant. He is curious whether those remarks, or notes from his personal setup, will appear in the configuration automatically.

The litigation-legal plugin's `/cold-start-interview` skill, in Anthropic's claude-for-legal repository, rules that out. It tells Claude to build the practice profile, the configuration file the plugin reads, only from the user's typed answers and from documents uploaded during the interview. Claude is instructed not to read `~/CLAUDE.md`, the user's personal Claude history or other conversations, and not to pull practice facts from ambient context.

His earlier remarks are visible in the current conversation, so the skill says to ask before using them. The setup note states the rule: "Nothing personal gets folded into your practice configuration unless you type it or approve it."